"Are we set up the way Anthropic suggests?" the studio head asked, and the developer who runs internal tools for a mobile puzzle-game company started opening Claude settings screens one at a time. He also worried that any built-in review might switch things on or off without asking.

The Security posture page in claude.ai does this comparison. It sits in **Organization settings** and measures the organization's Claude settings against Anthropic's recommended security controls, where a control is one recommended setting or practice. Opening it alters nothing, because Security posture reports on settings and does not change them.

To reach it, he selects the sidebar item **Security posture**. The page that loads is headed **Security Center**, so both names point to the same place.